**There's a config switch somewhere for moving to a newer Claude API version, right? I've looked through our Python settings for an hour.**

With the Anthropic Python SDK, the way to move is to upgrade the package. Each major version of `anthropic` sends its requests with the Claude API version that was current when that major version was released, so installing a new major version is how your application gets onto a newer API version. For example, SDK version 2.0.0 is the first to use API version `2026-10-21`. Anthropic has a guide titled "Migrating to API version 2026-10-21" that covers that upgrade. Once it's done, confirm which release your process loaded:

```python
import anthropic

print(anthropic.__version__)
```